The `delete secret` command for a Helm-installed Claude Enterprise MCP tunnel lists only two Secrets as written, so edit it to name each Secret you found for the install.

```bash
kubectl -n mcp-tunnel delete secret mcp-tunnel tunnel-connect
kubectl -n mcp-tunnel get pods,secrets
```

The second line verifies the result. Its output should show nothing from this install, apart from any renewal pods that stay on Argo CD.